Within a week of asking Anthropic for help, Syracuse University was in a beta program, and it implemented the beta immediately. That timeline is Jeff Rubin's, given in Anthropic's Q&A with him as the university's Chief Digital Officer. What his team had raised was the lack of any way to set spending limits for individual users, which it needed in order to handle quotas for Claude Code at an enterprise scale.